**Short token lifetimes in machine-to-machine MCP connections**

Compared with tokens delegated by a user, access tokens issued on an application's own credentials typically expire sooner. A Model Context Protocol (MCP) client that relies on such client credentials tokens has to get a replacement ahead of expiry rather than after it. Implementing this token refresh logic is a required step for any client using MCP's OAuth Client Credentials extension.